The comps-analysis skill in Anthropic's anthropics/financial-services repository gives Claude a ranked order of data sources for comparable company analysis. Claude is told to check first for MCP data sources: the S&P Kensho MCP, FactSet MCP or Daloopa MCP. If they are available, it should use them exclusively for financial and trading information and should not use web search. Bloomberg Terminal, SEC EDGAR filings or other institutional sources come into play only when those MCPs are unavailable.